Aisha manages a mobile team and wants an agent to read bug reports every morning. She does not want it closing tickets or changing project settings, and she is looking at a permissions screen with several boxes.

The Sentry triage quickstart for Claude Managed Agents limits access in two independent places. On Sentry's approval screen, which opens during `./agents/setup.sh`, Aisha leaves only **Inspect Issues & Events** and **Seer** checked and unticks **Triage Issues** and **Manage Projects & Teams**. Separately, the agent allowlists just four tools from Sentry's MCP server:

```
search_issues
search_events
get_sentry_resource
analyze_issue_with_seer
```

With those boxes set, the OAuth grant and the tool list are both read-only. The first limit depends on Aisha's choices at the approval screen, while the second is part of the agent itself.